**We're about to share our Claude Code plugin with other developers. What should the commands document, and how should they relate to the agents, skills and hooks we bundle?**

Two of the best practices in the plugin-dev plugin's command-development reference address this. Under documenting plugin structure, commands should explain required files, document script purposes and clarify dependencies.

Under integrating with plugin components, the reference assigns each component a role. Commands should reference agents for complex tasks, use skills for specialized knowledge and coordinate with hooks when relevant. Hooks execute automatically on events, and the reference's example of that coordination is a commit command that notes it will trigger the plugin's pre-commit hook for validation.